Amara is preparing to open a dog-grooming business and hasn't signed up with any advertising platform yet. She would like some ads drafted ahead of time, and she wonders whether she must register somewhere first. Collecting details from interested visitors also appeals to her, though she hasn't decided on it.

Both questions are answered by the listing for "Ads Creation & Copy - Automations.app", a Claude marketplace plugin that creates paid ads and writes ad copy. The listing states, "No ad account required." By that claim, Amara can use the plugin before she has an ad account, starting from a website URL, an offer, or a brand kit.

On collecting visitor details, the listing says, "Optional Poptin lead capture." Lead capture through Poptin is offered, and because it is optional, Amara can include it or leave it out while she makes up her mind.